**What counts as "source data" in a clinical trial?**

The NIH/FDA clinical trial protocol template, used by the clinical-trial-protocol skill in Anthropic's anthropics/healthcare repository, gives the definition in Section 10.1.9.1: "Source data are all information, original records of clinical findings, observations, or other activities in a clinical trial necessary for the reconstruction and evaluation of the trial." The test is whether the information is needed to reconstruct and evaluate what happened in the trial. The template defines a related term separately: electronic source data are data initially recorded in electronic form, so the format of the first recording is what places data in that category.